Allowing or blocking every marketplace repository under a GitHub organization takes one entry in Claude Code's managed settings as of release 2.1.223. That release introduced the owner wildcard, written `"owner/*"`, where the asterisk stands for all of the org's marketplace repos. The two managed settings that accept this wildcard form are `strictKnownMarketplaces` and `blockedMarketplaces`.